Scripts, resources, and instructions for a specialized task could be gathered into one organized folder and loaded by Claude dynamically, beginning October 16, 2025. This way of extending Claude's capabilities on the Claude Platform required the code execution tool to be enabled and did not work without it. Each such folder was called a Skill, and the beta that introduced them was Agent Skills (`skills-2025-10-02`).